# Troubleshooting Claude Code: Claude took a wrong path several turns ago

**Symptom.** A few turns back, Claude Code chose an approach that turned out to be wrong. The edits since then are built on that choice, and you are now untangling them one at a time.

**Fix.** Go back instead of fixing forward. The `/rewind` command returns the session to an earlier point in the conversation, and the rollback includes the file changes that Claude made along the way.

1. Press **Esc** twice, or type `/rewind`. Either action opens the rewind menu.
2. Choose the point just before things went sideways.
3. Give Claude the corrected direction from there.

**"I never turned checkpoints on."** There is nothing to turn on. Checkpointing, the feature that lets you return to earlier points, happens automatically and needs no setup.

**Why there may have been no prompt.** Claude Code's permission modes control how much Claude does without asking. In the default mode, Claude asks before risky edits and before risky commands. That check is about risk, and it differs from plan mode, where Claude presents a proposal and waits for approval before anything changes.

**Prevention.** For a refactor or any other change that reaches across multiple files, begin in plan mode by pressing Shift+Tab until you see "plan". It is the recommended starting mode for that kind of work because it builds trust: you read what Claude intends to do before it touches a file, and a wrong approach can be turned down at the proposal stage.